Rollout day is close for a museum's collection-cataloging tool, where an agent resizes scans and writes object records on a server in the building. The developer keeps a deployment checklist with the environment ID, the environment key and a writable `/workspace` directory. One line is still blank: which opt-in value the requests need for a pre-release feature.

The value is the beta header `managed-agents-2026-04-01`. The agent's jobs are handled by a self-hosted worker, a process that claims Claude Managed Agents sessions from a queue and runs their tool calls on the museum's hardware. Deploying such workers requires that header, because the feature is in beta on every model.

It is the only beta header listed as required for self-hosted workers. The requirement applies on the Claude API and on Claude Platform on AWS, so the checklist line reads:

```
Required beta header: managed-agents-2026-04-01
```